After starting a runner process for a Claude Code self-hosted environment (a Team and Enterprise public beta), you can confirm on claude.ai that it arrived. Go back to the **Cloud environments** page in admin settings and look at the environment's status. A few seconds after the runner starts, the label **No runners deployed** gives way to **Healthy**. The runner's own entry is one level deeper: it is listed in the **Runners** view, which you select on the environment's **Activity** tab.